Priya is comparing gasket quotes and wants the total cost at each order quantity. Three suppliers gave a price per piece, but one gave only a price for the whole lot, and she asks how that one will appear.

In the bid comparison of the Claude for Manufacturing plugin's supplier-quote-request skill, the Extended column is unit price × break quantity, computed by code. A break is one of the quantities that the quote package asked suppliers to price.

The lot-only bid has no unit price at that break, so its entry reads "not quoted per unit", with its `as_quoted` value, the supplier's own wording, beside it. Where a lot price is shown divided, the figure is labelled "derived from a lot price, not quoted" and is not ranked.